**My understanding is that in the X Content Intelligence plugin, asking about trending topics or my own feed goes to the analysis skill rather than the writing one. Do I have that correct?**

You do. Those requests are what `x-insights` is meant for. It is the skill in the X Content Intelligence plugin for Claude that scrapes X (Twitter) content and analyzes it for insights. Its description lists example requests that include "scan my X feed" and "what's trending on X", which match the two cases you raised. The same list also contains "scrape X", "analyze tweets" and "get X insights". Writing is handled by the plugin's other skill, `x-content-generator`, which generates X content based on community insights and trends.